**Q: Claude API: where do I check my tier and rate limits?**

Look in the Claude Console. It shows both the usage tier you've been assigned and the rate limits that currently apply to your use of the Claude API.

The tier you see there was assigned automatically, so it doesn't reflect something you selected or bought. The limits shown are worth knowing if you expect to need more room, because the Claude Console is also the place to request higher limits, and that request is open to you once you're using at least 50% of your current ones.